**Claude Desktop home set to Chat only**

**Claude Desktop home** is a Claude for Government setting under Product availability. Setting it to **Chat only** allows Claude Desktop to be deployed to Windows devices that do not yet meet the virtualization requirements of Cowork, the app's agentic workspace. A tenant administrator or organization owner makes this change first, for the users of those devices, for example through a directory group. Once the devices meet the requirements, reset **Claude Desktop home**.